`created_at` (`createdAt` in Java and PHP, `CreatedAt` in C# and Go) determines the order of every list in the Claude Tag API, a beta for Claude Enterprise organizations only. Results run from newest to oldest, and the API offers no other order. Page size is a separate control, `limit`, which is 20 unless you set it. Values from 1 to 100 are accepted, and anything outside that range returns `400` on every list.